Restarting a solar-installation quoting agent from a recap raises two worries for its developer. Were the roof measurements that a tool had just returned included? And can the homeowner's last few exchanges survive verbatim?

The agent uses message threads with the beta `compact_20260112` threshold compaction edit on Claude Platform on AWS. The summary in the `compaction` block spans the entire conversation, including the new messages of the request that hit the trigger, `tool_result` blocks among them. Those don't have to be sent again.

For verbatim recent turns, the create request of the new thread begins with the `assistant` message holding only the block. The chosen turns come after it, and the last message must be a `user` message. On models with preserved thinking, strip the `thinking` and `redacted_thinking` blocks from those added turns.